**What the Slack connector's listing says it is for**

The Slack connector, an integration between Claude and Slack, is described in its Claude marketplace listing as a way to share messages and create canvases directly. The listing also gives the intended benefit. In its words: "Connect to Slack to share messages and create canvases directly to simplify collaboration and boost productivity." Simpler collaboration and higher productivity are the listing's own claims about the connector.